Hannah maintains a payments service and wants only pushes to the main branch of one specific repository to receive Anthropic access for deployment.

The example usage for `anthropic_federation_rule` in the Anthropic Terraform provider (public beta) has this shape. Its IDs are placeholders that Hannah swaps for her own:

```terraform
resource "anthropic_federation_rule" "example_federation_rule" {
  issuer_id = "fdis_01SDCCSbTxrXDpWc1phhtcfK"
  match = {
    claims = {
      event_name          = "push"
      ref                 = "refs/heads/main"
      repository_id       = "123456789"
      repository_owner_id = "987654321"
    }
  }
  name        = "prod-deploy-pipeline"
  oauth_scope = "workspace:developer"
  target = {
    service_account = { service_account_id = "svac_01SDCCSbTxrXDpWc1phhtcfK" }
  }
  workspace_id = "wrkspc_01AbCdEfGhJkLmNpQrStUvWx"
}
```

The `match.claims` map holds exact-match pairs checked against top-level claims of the verified JWT, the identity token her pipeline presents. Here it pins the event, the branch ref, the repository ID and the repository owner ID. The rule grants `workspace:developer` to a service account target in the one workspace named by `workspace_id`.